Enterprise-Managed Authorization is an extension to the Model Context Protocol (MCP), identified as `io.modelcontextprotocol/enterprise-managed-authorization`. It lets an organization control access to MCP servers centrally, using the identity provider (IdP) that the organization already has. With the extension in place, the IT or security team manages access policies in one place. Employees no longer authorize each MCP server individually.